**The Admin API across organization types**

The Admin API is one set of endpoints under `https://api.anthropic.com/v1/organizations/`, serving Claude Console and Claude Enterprise organizations alike. Member and invite endpoints are common to both. Group endpoints and custom-role endpoints belong to the same API but exist for Claude Enterprise only, so a Claude Console organization cannot call them. The two organization types authenticate with different Admin API keys.